The computer toolset class is a beta part of Anthropic's Python and TypeScript SDKs for the Claude API. It supports computer use, the tool that lets Claude control a desktop your application provides. The class does two jobs: it parses each action Claude requests, and it builds the result that goes back to Claude. For developers in those two languages it is the recommended place to begin.